Lena, a QA lead, wants everyone on her team to run the same bug-triage request on the same model. She had planned to ask them to change their usual setting and switch it back afterward.

That step is unnecessary. The `model` parameter in a `https://claude.ai/code/new` link takes a model ID such as `claude-sonnet-5-5`. The Claude Code session runs on that model, while the default model of whoever opens the link stays as it was.

```text
https://claude.ai/code/new?model=claude-sonnet-5-5&q=Triage%20this%20bug
```

The parameter requires the Claude app for iOS version 1.261109 or later, or for Android version 1.261118 or later. The app ignores it when the person can't pick that model, when their organization sets the model, or when the linked model supports Auto mode and their default doesn't. Some Android accounts also ignore linked models that lack Auto mode support.